**The `readyz` check and its three statuses**

`readyz` is the readiness check of a self-hosted Claude Managed Agents server. On the Docker Compose stack, call it like this:

```bash
curl -s http://127.0.0.1:8400/cma-server/readyz
```

An answer of `"status":"ready"` means the server is ready. `"status":"degraded"` can appear for a few seconds right after start while the first checks run, and it needs troubleshooting only if it persists. `"status":"not_ready"` also calls for troubleshooting.